**Can I see what each person costs us when they use Claude Tag in Slack channels?**

*Finance wants to charge departments back for Claude Tag. Is there any way to split the channel spend by employee?*

Yes. The Usage and Cost Analytics API reports your organization's spend, and its cost endpoint (`GET /v1/organizations/analytics/cost`, in beta) can break Claude Tag channel spend out by the Slack user Claude did the work for. Group the request by `claude_tag_user_id` and each attributed Slack user comes back as a row. Those rows let you assign spend to people or departments for showback (reporting the cost) or chargeback (billing it internally). The Analytics API is available to organizations on a Claude Enterprise plan. Some spend has no attributable person, so the per-user rows can add up to less than your Claude Tag total.